Bulk document intake, Step 2 of the `onboarding` skill in the Claude for Manufacturing plugin, is placed after Step 1 on purpose. Step 1 establishes which connectors to the plant's systems are live, so the document list never asks for something a connector already covers. A part master, for example, is not requested when the ERP (NetSuite or Infor M3) is connected. Each covered line carries this tag:

`(skip — <system> is connected)`

The tags are generated line by line from Step 1's results and never come from a fixed list.